**My client sends one tool result, reads the next response and exits. It worked in the demo, yet longer jobs end with no answer. What did I miss?**

The client has to loop, because Claude's code can pause more than once. With programmatic tool calling on the Claude API (tools called from code through the code execution tool, version `code_execution_20260120` or later), inspect two things after every continuation: the response's `stop_reason` and the `caller` on each `tool_use` block.

When `stop_reason` is `"tool_use"` and a `caller` names a code execution version, such as `"type": "code_execution_20260120"`, the code is waiting again. Send one user message containing a `tool_result` for every pending programmatic call, along with the history, the `container` ID and the same `tools`. Repeat until the code execution completes and Claude finishes the turn.